**How do I make sure a single classifier run in Claude Approvals never costs more than $5?**

You can set a cap, but it isn't a guarantee. Add this line to the custom classifier's `def.yml`:

```yaml
budget: { cost: 5 }
```

The `cost` value is in whole US dollars. Approvals stops the run once its estimated spend reaches that amount, and because the trigger is an estimate, the actual bill can come out higher. Without any `budget`, the cap is $10, which is also the maximum for `cost`.

A run that hits the limit gives no answer, and the rule's condition reads `incomplete`. Going under $5 risks stopping a run on a large pull request before it answers. Claude Approvals is in public beta on Team and Enterprise plans.